**We enabled fine-grained tool streaming on the Claude API and now our JSON parser throws errors on tool inputs. Is the API broken?**

No, your client is missing a case that the feature requires it to cover. Fine-grained Tool Streaming in the Claude API streams tool inputs, the arguments of a tool call, as they are written. What arrives can be partial or invalid JSON, and handling that is the client's job. A parser that assumes a complete, well-formed object will throw on such input. Add a code path for input that doesn't parse, covering both the partial case and the invalid case, so that one bad tool input doesn't crash your app.